**What `Enterprise managed settings (remote)` confirms**

After naming an organization in `allowedAdminConsoleOrgUUIDs` in a computer's managed settings, an admin needs evidence that the Enterprise Admin Console setup works. The value to look for is `Enterprise managed settings (remote)`, which appears in the **Setting sources** row. To see that row, ask a developer on a configured computer to sign in first and then run `/status` in Claude Code.